Pieces in a desktop chess trainer move only when they are picked up and dropped on a new square. The same trainer has an annotation pen for sketching bent arrows. A developer wants an agent to exercise both.

For the piece, Claude's `computer_toolset_20260801` computer use toolset offers `left_click_drag`. The application presses at `start_coordinate`, drags to `coordinate` and releases:

```json
{
  "type": "tool_use",
  "id": "toolu_01Ed6j9VnA3yPw5rB8cQ2gSe",
  "name": "left_click_drag",
  "toolset_name": "computer",
  "input": {
    "start_coordinate": [200, 300],
    "coordinate": [600, 300]
  }
}
```

A bent arrow has a corner that two points can't describe. Drags that `left_click_drag` can't express are assembled from smaller members: `mouse_move` positions the cursor, `left_mouse_down` presses the button there, further `mouse_move` calls trace the path, and `left_mouse_up` releases. Because `mouse_move` never clicks, it also serves for hovering over an element.